A site reliability engineer wanted a log review to run on her own computer at 07:30 on weekdays only. She had been setting a phone alarm and starting the task by hand each morning.

A local routine in Claude Desktop's Code tab fit the job. Version v1.15962.0 (2026-06-25) added support for custom cron expressions when scheduling local routines. A cron expression is a compact string that describes a repeating schedule, and in the common five-field form her timing reads:

```
30 7 * * 1-5
```

That means minute 30, hour 7, Monday through Friday. On v1.15962.0 or later, she could supply her own cron expression when scheduling the routine and retire the alarm. The release note described this support for local routines specifically.